**FAQ: what you can't reverse around Enterprise Frontier Safeguards**

Enterprise Frontier Safeguards (EFS) is a beta feature set up in the Claude Console on Claude Platform. Several related choices are permanent or need Anthropic's help to change.

**Can we turn Access Transparency off?**
No. Access Transparency records Anthropic personnel access to the data it covers, and once on, it stays on. Your Anthropic account team can say which organizations and workspaces have it.

**Will changing our settings remove stored requests?**
Reconfiguring a workspace or organization doesn't remove copies already kept. Once the organization has EFS access, workspaces configured to retain data, in Anthropic-managed storage or in your own bucket, may keep copies of API requests and responses.

**Can we read those copies?**
Only in two cases: you connect **Safety Case and Transcript storage**, or Anthropic flags a copy for your review.

**We selected Customer use by mistake. Can we switch back?**
Not by yourselves; contact Anthropic support. In the Verification Portal (`portal.anthropic.com`), **Customer use** means people outside your business use your product or service, and **Internal use** means only your team uses Claude. The answer can take effect immediately, and moving to Customer use ends internal-only access and can block some requests.

**Is the move from Internal use to Customer use always self-service?**
Support handles some of these switches. Examples are organizations whose company accepted the EFS terms, and organizations with Cyber Verification Program access or any form of zero data retention.

**Can we remove the record that an organization doesn't process protected health information (PHI)?**
You can't remove it yourself. Only Anthropic support can, and removing it can end the organization's EFS access and make its API requests fail.